**Scenario walk-through: choosing a primary and a second model for resumable turns**

A team building a long-form writing tool on the Claude API plans to use Resumable Messages, a beta feature in which a paused turn continues through resuming requests. The team also wants another model to take over when a turn is refused. Three questions shape its shortlist.

**Which models are eligible?** Support for Resumable Messages covers fourteen models. The Opus entries are `claude-opus-5-6`, `claude-opus-5-5`, `claude-opus-5`, and `claude-opus-4-8`. Sonnet contributes `claude-sonnet-5-6`, `claude-sonnet-5-5`, and `claude-sonnet-5`, and Haiku contributes `claude-haiku-5-5`. The remaining six are `claude-fable-5-2`, `claude-fable-5-1`, `claude-fable-5`, `claude-mythos-5-2`, `claude-mythos-5-1`, and `claude-mythos-5`. A candidate missing from that list is dropped.

**What does a takeover do to output charges?** In an ordinary turn, resuming never makes a piece of output count toward `output_tokens` a second time, so a turn of four requests is charged once for each piece it generated. A takeover can cost more. If the second model starts the refused text again, the team pays for what the first model wrote and for what the second model writes. The estimate therefore needs an output line for each model.

**What does a long turn do to input charges?** The prompt grows as the turn proceeds, because a resuming request includes earlier output for the model to see. On some models, that growth can trigger long context pricing. The team checks each shortlisted model for this and estimates from the prompt size expected late in the turn, since the opening prompt is the smallest one.